ANOVA, the Mann-Whitney U test and the chi-squared test each have a defined use in the statistical-analysis skill of Anthropic's Data Analyst plugin. ANOVA compares the means of three or more groups, such as multiple segments or variants. The Mann-Whitney U test handles two groups with non-normal data, including skewed metrics and ordinal data. The chi-squared test checks for association between two categorical variables.